**libGL error (Mesa) with the Zoom Meeting SDK**

"libGL error: MESA-LOADER: failed to open swrast" is an error that can appear when running the Zoom Meeting SDK on Linux. The Zoom plugin's Linux reference resolves it by installing Mesa packages. On Ubuntu it lists `mesa-libGL` and `mesa-dri-drivers`, installed with `apt-get`. On CentOS it uses `yum` and adds a third package, `mesa-libGL-devel`.

```bash
# Ubuntu
apt-get install mesa-libGL mesa-dri-drivers

# CentOS
yum install mesa-libGL mesa-libGL-devel mesa-dri-drivers
```